**Design review notes: is this Claude Design prototype ready to build?**

*Prototype: account admin panel with a searchable table and a detail drawer. Next step: implementation in Claude Code.*

**1. Names are too vague.** The artboards (the separate screens on the canvas) and several components have labels that say nothing about their purpose. Claude Code reads artboard and component names in the design, so rename them before the handoff. "Account table" and "Account detail drawer" would do.

**2. A decision is undocumented.** We chose tabs over a sidebar, and the reason was only discussed in a meeting. Put it in a note on the artboard, where Claude Code can read it. Adding notes on the canvas comes with "Can edit" access, as does changing the design directly.

**3. States are missing.** Only the normal screen exists. The empty, error and loading states should be requested before the build starts. This is a larger change, so ask Claude in the conversation:

"Show how this page handles the empty state, the error state and a loading state. Put each on its own artboard next to the current one."

Another layout alternative would be requested the same way.

**4. Data extremes are untested.** Ask Claude how the table behaves with very little data, and how it behaves with far more accounts than we expect.

**5. One small fix.** The drawer heading needs new wording. Any editor can retype it by hand. An editor in our organization can instead send a comment on that element to Claude as a request.